Short test stories continue perfectly in a children's-book writing app, yet long ones fail. The developer finds that the value saved for continuing sits in a `VARCHAR(1024)` field, a width chosen after looking at one small sample.

That value is a resumption token from Resumable Messages, the Claude API beta (header `resumption-2026-10-08`) for continuing a stopped turn. Its length isn't fixed: it grows with the incomplete block, the piece of content that was unfinished at the stop. No sample reveals a safe width, so the token doesn't belong in any column or header that has a size limit. The app should move it to storage without a cap.

The app's request-size check must include the token too, because it counts toward the request size limit. On a cloud platform, the limit that applies is that platform's own.